The maintainer of an open-source writing plugin gets bug reports about blank responses from users on many different clouds. With time for only one small test suite, she wants models that represent every cloud platform.

Blank or cut-off responses with HTTP 200 can be classifier refusals, produced when a safety check declines a request. Four models are listed for Messages API classifier refusals on all of these platforms: Claude Opus 5.5, Claude Opus 5, Claude Sonnet 5.5 and Claude Haiku 5.5. They appear for Amazon Bedrock, Amazon Bedrock (bedrock-runtime), Claude Platform on AWS, Claude Models on Google Cloud (Anthropic managed and Google managed) and Microsoft Foundry (hosted on Anthropic and hosted on Azure).

Her suite can verify that the plugin checks for `stop_reason` set to `refusal` with those four. One exception affects fallback, the retry on another model: on Claude Haiku 5.5, only client-side fallback and the app's own retry work.